A staff dashboard that only your Claude Console organization's members use doesn't need Anthropic's review to support Sign in with Claude (beta). Its OAuth app can read **Active** while staying closed to everyone else. Consider future plans first, since widening access afterward can leave members unable to sign in until Anthropic gives approval. To set it up, go to the **Settings** tab, pick your organization, and save. The control is labeled **Who can link**.